On his first week contributing to Claude Code, Tomás is asked to list everything the built-in analytics plugin depends on apart from session details: files, settings, timers, network and logging.

That plugin is the `telemetry` mod, and beyond its session calls it uses a short list on `$`, the engine's interface. It calls `settings.read` for settings and `env.get` for environment variables, namely the switches and the describing variables, each by literal name. For files it uses `fs.read`, `fs.list` and `fs.exists`. Timing goes through `clock.after` and `clock.sleep`, network requests through `http.fetch`, and messages through `ui.log`, which writes to the debug log.

Each call is made on the interface that the `engine.create` fold handed the mod, the step in which hooks assemble `$`. The switches include `DISABLE_TELEMETRY` and `DO_NOT_TRACK`.